As a Beta Service, Claude Platform OAuth is prerelease software, and apps set up for Linked billing (where customers pay for Claude usage through their own Claude organization) rely on it. Two sets of terms apply: the developer's agreement with Anthropic, for example the Commercial Terms of Service, and the Service Specific Terms. During the beta its endpoints, parameters, and behavior can change, and it might not be suitable for production use.